Asking for "opus" without stating a version leaves a choice among several Claude Opus models, and on the Claude API that choice falls on version 5.6. The string to use is `claude-opus-5-6`. A developer who writes "opus 5.6" explicitly arrives at the very same identifier, so the bare family name and that version number both mean Claude Opus 5.6.